The owner of a bakery keeps wholesale orders in Notion, and her nephew built a chat helper on `claude-opus-5-6` with a Notion tool server attached. He fears that every message containing the word "Notion" will hit the server, so he has begun writing a keyword filter.

The filter is unnecessary. With the MCP connector, the beta Messages API feature for remote Model Context Protocol (MCP) servers, supported Claude models such as `claude-opus-5-6` call a tool when the request maps to that tool's described capability. They do not call one for general knowledge questions about the connected service.

Two messages show the split. "What's in my Projects database?" asks for the user's own content and triggers the tool. "How do Notion databases work?" is general knowledge, and Claude answers it directly. If he wants a different balance, the system prompt can steer how readily Claude calls MCP tools.